Several formulas in a shared budget workbook changed overnight, and Kenji, who maintains his company's monitoring dashboards, is puzzled. His alert for "actions Claude took without asking" never fired.

Kenji receives Claude for M365 traces through a custom OpenTelemetry collector, which Claude Enterprise organizations and direct-provider deployments (Amazon Bedrock, Google Cloud Vertex AI, Microsoft Foundry, LLM gateway) can configure. His alert matches `agent.tool_execution` spans whose `tool.accept_decision` is `auto_accept`. Scripts that Claude writes run through the tool `execute_office_js`, and in "Ask before edits" and "Accept all edits" mode that tool is usually recorded as `deferred`. A filter or alert on `auto_accept` alone therefore misses every script in those two modes.

To list every script Claude ran, including the ones that changed the document, he should filter `agent.tool_execution` spans on `tool_name` equal to `execute_office_js`.